A curl test with the right header rescued a stuck chat, so the developer of a catering quote builder on `claude-opus-5-5` copied the `thinking` settings into the app's SDK call. The app's requests come back with an error asking for a header.

On the Claude API, `thinking.block_binding.prefix_mismatch_behavior` controls what happens to thinking blocks that fail the prefix check, the test of whether content before a block has changed. The setting needs the beta `thinking-binding-controls-2026-08-01`. Over raw HTTP, that is this header:

```text
anthropic-beta: thinking-binding-controls-2026-08-01
```

With an SDK, the developer calls the beta Messages method and passes that beta along with the `thinking` object holding `"drop_block"`. Should the error go on asking for the header after that, the header never arrived at the API. Once it does, invalid thinking is dropped, which can cost more and affect quality and latency.